**Q: Our old Claude Opus client has a pile of beta headers. Which ones do I delete for Claude Fable 5.2?**

That depends on how old your current model is. From Claude Opus 4.5 or earlier, remove these from your Messages API requests:

- `effort-2025-11-24`
- `interleaved-thinking-2025-05-14`
- `fine-grained-tool-streaming-2025-05-14`

After dropping the third, turn on fine-grained streaming for each user-defined tool that needs it.

From Claude Opus 4.1 or earlier, remove those three plus two more:

- `token-efficient-tools-2025-02-19`
- `output-128k-2025-02-19`

The steps are cumulative, so the one for Claude Opus 4.7 or earlier applies in both cases: remove any context-window beta header before sending to `claude-fable-5-2`.